A product marketer has tried the company's new AI tool on a few quick errands and shrugs; it saved minutes, and she can't see why colleagues are excited. Kolin Koehl, Sr. Director of Product Management and GM of Service Hub at HubSpot, spoke to that situation in Anthropic's Q&A on Claude Cowork, which gives Claude access to local files and lets it complete tasks autonomously. Koehl's advice for teams getting started was "Feed it your actual work." The two examples Koehl gave were telling it to run your weekly competitive analysis and asking it to find pain points in customer interviews you may have missed. Koehl added a warning: "If you only use Cowork for five-minute chores, you'll never feel the step-change in leverage."